Wanting more headroom before a deadline, graduate student Noor tries to change how much she is allowed to spend, and Claude Code answers with a line of this shape:

```text
Could not update your spend limit: <reason from the server>
```

The server rejected the spend limit change that she made, and the text after the colon explains why. Noor should read that reason and choose a limit that satisfies it, such as a lower amount. If the change keeps failing, she can make it from her claude.ai billing settings in the browser instead. A message with no reason attached is a different case: Claude Code shows that generic form when a failure such as a dropped connection comes with no explanation from the server, and a retry may succeed.